# Change request: raise the accepted token lifetime on a Microsoft Entra issuer

**System.** This request concerns a federation issuer in Anthropic's Workload Identity Federation. The issuer record tells the Claude API which Microsoft Entra tenant's tokens it may exchange for Anthropic access tokens. The affected workloads authenticate with Azure managed identities.

**Requested change.** Set `max_jwt_lifetime_seconds` to `86400`.

**Current state.** The issuer was created by the **Microsoft Entra** tile of the **Connect workload** wizard in the Claude Console, so it holds `7500`. An issuer left at its default would accept 1 hour. Managed identity workloads need `86400`.

**Justification.** Azure issues managed identity tokens with as much as 24 hours between the issued-at (`iat`) and expiry (`exp`) claims. With the 1-hour default, such a token is refused, and the workload sees only an opaque `401` `authentication_error` with the message `Authentication failed`.

**Alternative rejected.** Making the workload refresh its Entra token early is not possible. Azure caches each resource's token for that window and gives callers no means to force a new one.

**Why a separate change is needed.** The wizard has no field for this value, so it can be edited only once the issuer exists.

**Implementation.** Use either route:

1. Open `platform.claude.com/keys/workload-identity`, go to the **Issuers** tab, edit the issuer and enter `86400`.
2. Update the issuer through the Admin API.

**Risk.** A leaked Entra token remains exchangeable for longer once the issuer accepts a longer lifetime.

**Mitigation.** Confirm that the federation rule matches tightly on `oid`, the managed identity's object ID, because that match restricts which identities can exchange a token. If a token does leak, disable the federation rule.